**The setup component's three provisioning jobs**

The setup component is the part of the MCP tunnel stack on Claude Platform (research preview) that provisions credentials when programmatic access is used. Authenticating with Workload Identity Federation, it performs three jobs:

1. Fetch the tunnel token.
2. Generate a certificate authority (CA) and a server certificate.
3. Register the CA with Anthropic.

The manual flow has no such automation. There the operator starts from a tunnel created in the Claude Console, does each job by hand, and needs `openssl` 1.1.1 or later on the host.